Hundreds of lines of code scroll past in Omar's terminal, with no error and no Claude Code installed. A QA engineer on Windows, he had copied the install command from a wrapped line and caught only its first half, the part that downloads the script.

When a Claude Code install command prints script text, the part that executes it is missing. In PowerShell, `irm https://claude.ai/install.ps1` by itself just displays the downloaded script. Piping it to `iex` runs it:

```powershell
irm https://claude.ai/install.ps1 | iex
```

CMD, the Command Prompt, has the same trap. Running `curl -fsSL https://claude.ai/install.cmd` without `-o` prints the batch script to the screen and doesn't save it. The complete command is needed:

```batch
curl -fsSL https://claude.ai/install.cmd -o install.cmd && install.cmd && del install.cmd
```